**Q: Is there an official way to call Claude from Apple's own Swift AI framework, and when did it show up?**

Yes. On June 8, 2026, Anthropic announced Foundation Models framework support for Claude, delivered as a new Swift package. Foundation Models is Apple's framework for reaching models natively from Swift, and the package lets Apple developers use that framework to call Claude for more complex workflows. The announcement date and the availability date differ: Anthropic's post, titled "Building intelligent apps for Apple platforms with Claude in the Foundation Models framework," said the support would be available the following day.